A saved value of 1,440 minutes for inactive sign-out in a Claude for Government tenant can be a carryover from an older default. Tenants that were running on the earlier 24-hour default retained it, stored as 1,440 minutes, while the current default is half that, 720 minutes or 12 hours. The setting that holds this number is **Session idle timeout**, listed under **Sessions and access** on the **Config** page of the admin portal.